A translation agency's developer needs one Python function that takes a conversation, lets Claude work in a desktop terminology program, and hands back a record of what happened. Anthropic's simplified agent loop for the computer use tool has that shape:

```python
def sampling_loop(model: str, messages: list[MessageParam], max_iterations: int = 10):
    for _ in range(max_iterations):
        response = client.messages.create(
            model=model,
            max_tokens=4096,
            messages=messages,
            tools=TOOLS,
        )
        messages.append({"role": "assistant", "content": response.content})
        tool_results = process_tool_calls(response)
        if not tool_results:
            return messages
        messages.append({"role": "user", "content": tool_results})
    return messages
```

Here `client` is an `anthropic.Anthropic()` instance, `TOOLS` declares only `{"type": "computer_toolset_20260801"}`, and `process_tool_calls` is the application's helper that runs Claude's requested actions. She passes a supported model such as `claude-opus-5-6`. Each round sends one Messages API request with `max_tokens=4096`. Both exits give her the `messages` history: the early return when Claude stops requesting tools, and the final return when the iterations are used up.